**Before I add Revealed to Claude, I'd like the exact tool names it exposes. How many are there?**

The Revealed connector for Claude provides 14 tools. Five have names beginning with `get_`: `get_account`, `get_account_brief`, `get_company_signal`, `get_company_signals_by_tag`, and `get_person`. Four begin with `list_`: `list_accounts`, `list_people`, `list_personas`, and `list_tracked_signals`. The remaining five are `mcp_status`, `plan_usage`, `recent_changes`, `recommended_actions`, and `top_actions`. Because the connector is read-only, none of these tools writes back to Revealed or touches a CRM, email, or calendar. A Revealed account is required, and access covers only your own Revealed workspace and account book.